**I've signed plenty of AWS requests, but which service name goes into the SigV4 signature for Create External Key on Claude Platform on AWS?**

Use `aws-external-anthropic`. It is the same string that opens the hostname, `aws-external-anthropic.$AWS_REGION.api.aws`, so you can read it off the URL you are calling. In curl's AWS Signature Version 4 option it is the last of four colon-separated parts, after `aws`, `amz` and the region:

```bash
--aws-sigv4 "aws:amz:$AWS_REGION:aws-external-anthropic"
```

Pair that option with `--user "$AWS_ACCESS_KEY_ID:$AWS_SECRET_ACCESS_KEY"`. The signed request is a POST to `/v1/organizations/external_keys`, the beta Claude API endpoint that creates an external key config, meaning a CMEK configuration owned by your organization that identifies a KMS key.